# How to Write a Strategic Fit Bucket for the S&P Global Corp Dev Tear Sheet

These steps follow the Corporate Development (Corp Dev) reference in S&P Global's tear-sheet skill, which guides Claude in profiling an acquisition target. They apply to all three buckets of Strategic Fit Analysis: Customer Overlap, Technology / Product Complement, and Competitive Displacement. Customer Overlap serves as the illustration.

1. **Check whether the acquirer is known.** If the user has said who the buyer is, tailor the bucket to that company. Otherwise write generically, while keeping the treatment analytical.
2. **Combine two inputs.** Read the relationship data alongside the business overview and draw connections between them. The work is synthesis.
3. **Ask the bucket's question.** For Customer Overlap, the question is whether the target's customers also purchase from the acquirer or its industry.
4. **Lead with the insight.** The opening sentence says what the finding means for an acquisition. With shared customers, that covers both the easier cross-sell and the danger of channel conflict.
5. **Support it with one specific data point.** Name the shared relationship and spell out its implication. Company names listed without explanation do not count as analysis.
6. **Stop at three sentences.** The 2-3 sentence target is a hard constraint. Any further detail moves to Integration Considerations, a later part of the tear sheet.

The limit has a practical cause. According to the reference, actual outputs frequently balloon to 5-7 sentences per bullet, and this is the primary driver of spillover onto a third page.